**Provisioning rules (SCIM)** is a section of the Claude for Government console that shows up once SCIM directory sync is connected. Its rules match on directory groups that the identity provider has synced, and they decide which organization a user is placed in when the directory provisions or updates them. Groups are chosen from a picker of synced groups, so one that hasn't synced yet isn't listed. Users who are already placed can be moved when a rule is added, reordered, or removed.